Viktor, a backend developer, committed a configuration file for his team's ticketing server to the service repository and asked Claude in Slack to look up a ticket. Claude had cloned the repository and was following its written conventions, yet it had none of the server's tools.

The file was `.mcp.json`, which describes MCP servers, and Claude Tag doesn't load it from a repository. When Claude clones a granted repository, `CLAUDE.md` and `.claude/rules/*.md` load, but `.mcp.json` does not. Committing it gives Claude Tag no MCP server.

Two routes do work. The server can be added as a connector. Alternatively, Viktor can move the `.mcp.json` into a plugin, next to the plugin's `.claude-plugin/plugin.json`, have the plugin attached, and then have the credential that the server needs added.